Rung 3 of the hours ladder in the `quote-build` skill of Anthropic's Claude for Manufacturing plugin is geometry-derived hours, produced by either the CAM path or the feature path from a geometry estimate. Two conditions apply. The estimate's `approval.status` must be `confirmed`, or `draft` with the estimator's explicit say-so given in the current run and recorded. The `cutting_data_basis` must be `plant_library` or `estimator_entered`. Anything on `fusion_default` cutting data is excluded, as is anything from an unconfirmed model with no say-so.